A support specialist named Bea is helping a user who agreed to a permission prompt last month, later changed some settings, and can no longer recall whether he took that agreement back. Anthropic's Compliance API records both moves. `user_consent_recorded` is logged when a user grants a consent for a specific entity; consumer health consent for an MCP (Model Context Protocol) server is one example. `user_consent_revoked` is logged when a user revokes a previously granted consent for a specific entity.

```
GET /v1/compliance/activities?activity_types[]=user_consent_recorded&activity_types[]=user_consent_revoked
```

Bea adds the user's ID in `actor_ids[]`, a filter that currently accepts only `user_...` IDs, to see just his activities. Each consent concerns a specific entity, so a revocation entry should not be read as the user withdrawing every consent he has given.